**We taught Claude Tag something in #data-eng. One convention showed up in #analytics and another didn't. Why the inconsistency?**

The two were most likely saved as different kinds of notes. Claude Tag keeps two kinds in a Slack workspace.

Channel notes hold what applies to one channel: its conventions, who owns what, and decisions made there. Claude reads them while working in that channel, so a note kept for #data-eng itself stays in #data-eng's channel notes.

Workspace notes hold what applies across the workspace, such as organization-wide conventions. Claude can add to them from any public channel and reads them in every channel in the workspace, private channels included. A convention saved as a workspace note while working in #data-eng is therefore available when you ask in #analytics.